Java, PHP and Ruby SDK helper options exist for structured outputs on Claude Platform, with each of the three language SDKs having options of its own. Structured outputs is the stable Claude API feature that holds Claude's response to a JSON schema included in the request, on supported models such as `claude-opus-5-6`. The options belong to the structured outputs SDK helpers, a topic that also covers how the SDKs transform schemas. Sending a raw schema is a different route, meant for a schema that comes from a file, an OpenAPI spec or runtime code and not from a type in the developer's language.